At a language-tutoring startup, a developer updated the company's OAuth app while its connector was waiting for Anthropic's review. The update started a review of the app, and the connector request was canceled. She now has to tell her manager when the team should resubmit, since the launch plan depends on learners registering straight from Claude.

That registration flow is sign-up from your connector, which belongs to the Signing in with Claude beta. People who add the connector see a dialog box in Claude offering **Continue with Claude**.

After an app change cancels a connector review request, the time to ask again is after the app's review ends. The canceled request is no longer open, and its connectors sit at **Test link only** or **Not approved**. Her plan is to follow the app's review in the Claude Console until it finishes, then make a fresh connector review request.